`httpHookAllowedEnvVars` is a Claude Code setting that holds an array of environment variable names and limits which ones HTTP hooks can interpolate into request headers. A hook covered by it can use a variable only when two lists name it: the hook's own `allowedEnvVars` and this key's list, merged across settings files.

```json
{
  "httpHookAllowedEnvVars": ["MY_TOKEN", "HOOK_SECRET"]
}
```

The key is unset by default, in which case each hook's `allowedEnvVars` applies.